To learn which organization and which agent sent a request through Claude Tag's Federated agent access, a verifier looks for a string shaped by the IETF WIMSE working group's workload identifier specification:

```text
wimse://identity.anthropic.com/org/<your organization ID>/agent/<agent ID>
```

A `/` or `:` never appears inside either ID, since only letters, digits, underscores, and hyphens are allowed. The segment beginning `org_` is the organization, and the one beginning `cagt_` is the agent. This string is the identity token's subject, the `sub` claim.